Refusal fallback middleware is missing from the Claude API's beta Rust SDK, so Rust code has the server handle fallbacks. On a platform without that option, the application retries on the fallback model itself. The server-side feature is a beta: it needs the beta params type, the header `server-side-fallback-2026-07-01`, and the setter `.fallbacks(BetaFallbacksParam::Default)`.

```rust
use anthropic::types::beta::messages::{BetaFallbacksParam, BetaMessageParam, MessageCreateParams};

let params = MessageCreateParams::new(
    "claude-opus-5-6",
    [BetaMessageParam::user("Review this shell script.")],
    16000,
)
.add_beta("server-side-fallback-2026-07-01")
.fallbacks(BetaFallbacksParam::Default);
let message = client.beta().messages().create(params).await?;
```